**A note to a new colleague about the effort line in our Claude requests**

You asked why every Claude Messages API call we make spells out an effort level. Here is one of them, in Python:

```python
client = anthropic.Anthropic()

response = client.messages.create(
    model="claude-sonnet-5-5",
    max_tokens=4096,
    messages=[{"role": "user", "content": "Explain why this recursive parser overflows the stack"}],
    output_config={"effort": "high"},
)
```

Dropping the last argument would not switch effort off. The request would simply run at the model's default, which for Claude Sonnet 5.5 on the Claude API happens to be `high`. Defaults are not uniform across models, though, so swapping the model name could move us to another level unnoticed. Managed Agents adds a second source of surprise: it applies a default too, and for some models that default differs from the one in the Messages API.

Please don't read effort as a thinking switch. Whether Claude writes thinking blocks ahead of its answer is the job of the `thinking` parameter. Effort sets how much work goes into the response as a whole, covering text, tool calls and any thinking, and it therefore applies whether thinking is active or not. The word `adaptive` names a thinking mode and never goes in the effort field.

We lean toward higher levels for complex reasoning and agentic coding, because those workloads gain from them. Treat that as a starting hypothesis. The right level depends on the model and the workload, and its impact changes with the type of task, so run our own cases at the candidate levels before anything ships.